How does Claude know that a particular custom skill fits the request in front of it? It relies on a short statement, written by the skill's author, of what the skill does and when to use it. The wording should spell out specifically which situations the skill applies to, for instance by naming presentations and documents for a branding skill. That statement is the skill's description, a required field in the metadata at the top of skill.md.